**Our project pins an older Anthropic SDK. Can I list Claude Academy enrollments with it?**

*I'd rather not touch dependencies unless it's necessary.*

Plan on upgrading. To call the Admin API's Claude Academy enrollments endpoint through an SDK, you need the latest version of that SDK. The same holds for the `ant` CLI: install its latest version if that is how you make the call. The requirement applies only when you use one of those tools.

The other prerequisite is an Enterprise Admin API key with the `read:academy` scope, created in claude.ai by your organization's primary owner. The endpoint, which returns each member's record in each course, serves Claude Enterprise organizations only, and not those with HIPAA readiness enabled.